**I have `aws-external-anthropic:UpdateWorkspace`, and attaching a key is just a workspace edit. Do I really need KMS permissions of my own on Claude Platform on AWS?**

You do. Attaching a customer-managed encryption key (CMEK) draws on two sets of permissions, both held by the IAM principal you're signed in with.

For the workspace, you need either `aws-external-anthropic:UpdateWorkspace` or `aws-external-anthropic:CreateWorkspace`, so you have that half covered. For the AWS KMS key, you need all three of `kms:DescribeKey`, `kms:Encrypt` and `kms:Decrypt` on that key.

The access that the key policy gives the service principal `aws-external-anthropic.amazonaws.com` is a separate grant. Your own principal still has to hold those three KMS actions.